No ready-made package covers how a museum catalogues donated objects, so its software contractor has to supply that knowledge: a written procedure, a list of material terms and two sample records.

A custom skill for Claude Managed Agents (beta, header `managed-agents-2026-04-01`) is the container for it. A custom skill is a directory that the developer authors, holding a `SKILL.md` file plus any supporting files. The contractor writes the procedure in `SKILL.md` and places the term list and samples in the same directory.

The directory is uploaded to the workspace either as a zip archive or as individual files. Creating the skill returns an ID of the form `skill_*`, such as `skill_01AbCdEfGhIjKlMnOpQrStUv`. The contractor records that ID, because it is the value referenced when attaching the skill to the cataloguing agent. On Amazon Bedrock, agents get skills from folders instead of through the Skills API.